Tomasz maintains an MCP server that exposes his team's runbooks as readable documents. A colleague says one runbook comes through garbled, and he wants to see what the server advertises and what it actually returns.

He connects with the MCP Inspector web client and opens the Resources tab, which is shown when the server has the `resources` capability. It lists resources and resource templates together with their MIME types and descriptions, so a mislabelled type is visible in the list. Selecting an entry reads its content.

The tab also offers **Subscribe**, but only on servers that support subscriptions. The subscription mechanics differ by protocol era, so a legacy-era connection and a modern-era connection handle subscribing in different ways.